A message that says "Can you..." or "Please...", or that @mentions the user with a request, counts as something the user needs to act on. So does a task that is assigned or due soon, a question still waiting for the user's answer, or a review request. Such items form the Action Items category, one of four that Claude is told to use, with Decisions, Mentions and Updates, when following the digest skill in Anthropic's Enterprise Search plugin.